Length 1 is the norm of every Voyage AI embedding, so the cosine similarity of two such vectors equals their dot product. The retrieval example in the Claude Cookbooks embeddings guide relies on this. It compares the document vectors `doc_embds` with the query vector `query_embd` through `similarities = np.dot(doc_embds, query_embd)`, and then gets the index of the highest score with `retrieved_id = np.argmax(similarities)`, where `np` is NumPy.